"Unpublish" revokes access to a published Claude chat artifact, which is a legacy artifact made public with "Publish" on a Free, Pro, Max, or Ultra plan. The step can't be reversed: an unpublished artifact can't be published again, so sharing it later means creating a new artifact. Unpublishing also permanently deletes any personal and shared storage data the artifact used.